For a seasonal business, year-over-year (YoY) comparison is rated the gold standard among ways to set one period against another. Three other options sit beside it: same-day-last-year, which looks at one specific calendar day; week-over-week (WoW), which measures against the same day of the previous week; and month-over-month (MoM). That rating of YoY, and the list of four comparisons, belong to the trend analysis guidance in the statistical-analysis skill, part of the Data Analyst plugin in Anthropic's knowledge-work-plugins GitHub repository.